**Which fields should a results row carry in a Claude API eval so that cut-off responses are handled properly?**

Give every row that produced output a `stop_reason`. When the response hit `max_tokens`, add `status: truncated` to that row as well. The marker lets the eval count a clipped answer and show it in the results without averaging it in as wrong. Suppose a summarization case runs into the limit halfway through its last paragraph. It did produce output, so it keeps its row and appears in your count of truncated responses, but it doesn't pull the mean score down as though the model had answered incorrectly.